**Q: I never set `inference_geo` on my Claude Managed Agents agent. I assume a session locks in the workspace's region when it starts, so changing the default only touches new sessions?**

That assumption is wrong. With no `inference_geo` on the agent, each model request resolves to the workspace's `default_inference_geo` at serving time, not at session creation. If someone changes that default later, the change reaches sessions that are already running.

To stop depending on the default, pin the geography on the agent in `client.beta.agents.create` (Anthropic Python SDK) with `model={"id": "claude-sonnet-5-5", "inference_geo": "us"}`. The accepted values are `"global"` and `"us"`, within the workspace's `allowed_inference_geos`.